A founder likes his assistant's analyses but dislikes finding that it has already rewritten the hiring document before he saw its approach. His workaround is to type "tell me first what you intend to do" into every request.

Plan mode in the Claude Agent SDK is built for this. It makes the agent come up with a plan for the user to approve before it takes any action. The Claude Cookbook's Python chief of staff example enables it by passing `permission_mode="plan"` to `send_query()`, the example's own wrapper around its agent loop:

```python
from chief_of_staff_agent.agent import send_query

result, messages = await send_query(
    "/budget-impact hiring 3 senior engineers. Save your insights by updating the 'hiring_decision.md' file in /output_reports or creating a new file there",
    permission_mode="plan",
    output_style="executive",
)
```

In the published example that line is commented out, so he uncomments it to turn plan mode on.